Kwame is writing a small HTTP wrapper for his fintech team's admin tasks. One function detaches a workspace from a trace receiver, and he has to decide which Anthropic-specific headers the function should let callers set and whether any are mandatory.

The operation is the Claude API's beta Remove a Telemetry Destination Workspace endpoint, which removes one workspace from a telemetry destination's workspace list. It accepts two headers, both optional. `anthropic-version` is a string, and `anthropic-beta` is an array of AnthropicBeta values. Kwame makes both optional arguments. A request that sets the version and leaves out `anthropic-beta` looks like this:

```bash
curl https://api.anthropic.com/v1/organizations/telemetry_destinations/$DESTINATION_ID/workspaces/$WORKSPACE_ID \
    -X DELETE \
    -H 'anthropic-version: 2026-10-21' \
    -H "Authorization: Bearer $ANTHROPIC_API_KEY"
```

The `Authorization` header there carries the API key.